The Webhooks page of the Claude Console, at `platform.claude.com/settings/webhooks?workspace=default`, is where you register webhook endpoints for Claude Managed Agents (beta). An endpoint belongs to exactly one workspace, which you select in the workspace picker. The URL you supply has three requirements: it uses HTTPS, it is served on port 443, and its hostname is publicly resolvable.